# Questions and answers about sleep, weight, and nutrition in Claude for Android

**Who can use the health features?**
They are in beta for Pro, Max, and Ultra plans only, on Android 14 or later, for users in the US. The data comes from Health Connect, Android's centralized platform for health and fitness data, and Claude reads it only with permission.

**What can Claude read about sleep?**
It can read total sleep time, sleep stages, and time in bed.

**What about body measurements and food?**
Readable body measurements are weight, height, body mass index, and body fat percentage. Nutrition data includes calories consumed, macronutrients, and hydration, plus micronutrients if they are tracked.

**Can Claude log a weigh-in or correct a meal entry?**
No. Claude can read Health Connect data but cannot write or modify entries.

**How would a weight trend appear?**
Claude displays insights as native Android charts right in the conversation. Line charts track trends over time, including weight, pace, and heart rate. Bar charts compare activity across days or weeks, and progress indicators show goals and milestones. A tap on a chart element reveals more about that data point.

**After a sleep analysis, how should a follow-up alarm or timer be requested?**
State the type of action and its details, including dates, times, durations, and recipients where they apply. For an alarm, give AM or PM and any days on which it repeats. For a timer, mention its purpose so it can be labeled. Check content in the destination app before sending or saving.

**Is any of this medical advice?**
No. Claude is not a medical device and cannot provide medical guidance. Always consult a licensed professional.